To bill customers per page view, a theater seating scout counts how many times its address-checking function gets called. The totals come out well below the page loads in the browser's own log.

The counter is in the wrong place. In the browser toolset of the Claude Python and TypeScript SDKs (beta), the URL policy, passed as `url_policy` or `urlPolicy`, runs only for `navigate`. The SDK doesn't call it for other members, the toolset's actions such as `left_click` or `screenshot`.

Even within `navigate` there are exceptions. When `input.url` is `"back"`, `"forward"` or `"reload"`, the SDK skips the policy. Those three values still arrive at the `navigate` method of your driver, the class that operates the browser, so logic for history moves belongs there. Clicked links, form submissions and redirects are visible only to the driver as well.